Can a Sonnet or Haiku model return a feedback classification as JSON that matches a developer's schema? On Claude Platform, six of them can. From the Sonnet family they are `claude-sonnet-4-6`, `claude-sonnet-5`, `claude-sonnet-5-5` and `claude-sonnet-5-6`. From the Haiku family they are `claude-haiku-4-5-20251001` and `claude-haiku-5-5`. Each is a supported model for structured outputs, the feature that makes a response follow the JSON schema included in the request.